A procurement specialist has been asked to draft criteria for choosing an AI tool that will summarize user comments. He would like to know what another software company weighed when it made the same decision.

Anthropic's Claude Enterprise case study on Sourcegraph, a code intelligence company, gives four reasons. According to the study, Sourcegraph chose Claude for its community feedback work because of Claude's superior output quality, comprehension, consistency and reliability. The work in question was synthesizing and analyzing the vast amounts of community feedback that Sourcegraph collects. Justin Dorfman, its Open Source Community Manager, said of Claude, "It just feels and listens better." The only model version named in the study is Claude 3.5 Sonnet, which Dorfman mentioned when discussing future plans. The specialist can record the four reasons as Sourcegraph's, reported by Anthropic.